With Anthropic Java SDK v2, a builder given an explicit credential could still send a key or token picked up from the environment, either alongside the explicit one or as its replacement. Version 3 removes that possibility: the credential set on the builder is the only one used for Claude API requests. Environment credentials and on-disk profiles are skipped in that case, regardless of where in the builder chain the code calls `fromEnv()`.